**Q: One of our tunnel credentials ended up somewhere it shouldn't have. It's only a research preview MCP tunnel in Claude Enterprise, so can I upgrade it first and clean up the leak afterward?**

No, reverse that order. A leaked tunnel credential gets handled before anything else, and a research preview tunnel is not exempt. The usual advice for a research preview tunnel in claude.ai is to read the guidance on upgrading from research preview before doing expiry and renewal work, but a leak outranks that step too. Respond to the leak first. Once that is done, return to the upgrade guidance, and then to routine tasks such as tracking expiry dates and checking that the server certificate renews.